**First week with the Python SDK. What would a detailed per-day Claude cost export look like, end to end?**

Call the cost endpoint of the Usage and Cost Analytics API (beta) with one-day buckets and list the dimensions in `group_by`:

```python
import anthropic

client = anthropic.Anthropic()

rows = client.beta.organization.analytics.cost.list(
    starting_at="2026-09-01T00:00:00Z",
    ending_at="2026-09-08T00:00:00Z",
    time_bucket_width="1d",
    group_by=[
        "workspace_id",
        "model",
        "service_tier",
        "context_window",
        "inference_geo",
        "cost_type",
        "token_type",
    ],
    limit=1000,
)

for row in rows:
    print(row.starting_at, row.group.workspace_id, row.group.cost_type, row.cost.amount)
```

Each row is one day and one combination of the seven dimensions. The day comes from `row.starting_at`, the dimensions from `row.group`, and the cost from `row.cost.amount`. `ending_at` is required because `time_bucket_width` is set, and the SDK pages through the results as the loop runs.